**Working with vaults in the Claude API beta**

Credentials in the Claude API beta are created beneath a vault, and the vault itself is created with `POST /v1/vaults`. Existing vaults are listed with `GET /v1/vaults`. The path `/v1/vaults/{vault_id}` serves three purposes depending on the method: `GET` retrieves the vault, `POST` updates it and `DELETE` deletes it. Archiving uses `POST /v1/vaults/{vault_id}/archive`. The matching operation names are Create a Vault, List Vaults, Retrieve a Vault, Update a Vault, Delete a Vault and Archive a Vault.